**Q: What happens when the use case isn't in our registry?**

Claude classifies it and then proposes adding it. In the ai-governance-legal plugin from Anthropic's claude-for-legal repository, the use case registry is the company's record of its decisions on AI use cases. Step 6 of the use-case-triage skill tells Claude to suggest a new entry whenever a triage produced a classification that isn't in the registry yet. Two situations qualify: a no-match, and a near-match that revealed a gap. The suggestion opens with "I'd suggest adding this to your use case registry. Proposed entry:" and is followed by the entry itself. The stated purpose is that the next time the same request comes up, the answer is documented and consistent.